Workload Identity Federation authenticates a SPIRE workload to the Claude API in three steps once the SPIRE OIDC Discovery Provider is running. First, register the provider's discovery URL with Anthropic as a federation issuer. Second, write a federation rule that matches the workload's SPIFFE ID, its URI of the form `spiffe://<trust-domain>/<path>`. Third, have the workload present its JWT-SVID, the signed JSON Web Token carrying that ID, to Anthropic's token-exchange endpoint.